The build file of a public library's catalog search, a Java application in which Claude suggests books from a patron's description, lists two Anthropic dependencies: the main client and an add-on for Foundry. The maintainer is moving to the newer API version and wonders whether the add-on follows its own numbering.

It shares the main client's number. In the Java SDK, `com.anthropic:anthropic-java` 3.0.0 is the first version to use Claude API version `2026-10-21`, and version 3.0.0 of each companion artifact goes with it. The companions are `anthropic-java-bedrock`, `anthropic-java-vertex`, `anthropic-java-aws`, `anthropic-java-foundry`, `anthropic-java-google-cloud` and `anthropic-java-mcp`.

He therefore sets both `anthropic-java` and `anthropic-java-foundry` to 3.0.0 in one upgrade. That change is released together with his fixes for the breaking changes, once the application has been tested against `2026-10-21`.